`tool_choice` is a parameter of Claude tool use that specifies how Claude should call the tools supplied with a request. Tools are functions described to Claude in the `tools` list, and `tool_choice` sits next to that list in the same call. In the Anthropic Python SDK, both are arguments to `client.messages.create`, as in this request to Claude Haiku 5.5:

```python
from anthropic import Anthropic

client = Anthropic()

web_search_tool = {
    "name": "web_search",
    "description": "A tool to retrieve up to date information on a given topic by searching the web",
    "input_schema": {
        "type": "object",
        "properties": {
            "topic": {"type": "string", "description": "The topic to search the web for"},
        },
        "required": ["topic"],
    },
}

response = client.messages.create(
    model="claude-haiku-5-5",
    messages=[{"role": "user", "content": "What color is the sky?"}],
    max_tokens=2048,
    tool_choice={"type": "auto"},
    tools=[web_search_tool],
)
```